Not every scheduled trigger in Claude Managed Agents (beta) leads to a session. The environment might have been archived, or session creation might hit a rate limit, among other reasons. Watching sessions alone would miss such attempts, because no session was created. To cover successes and failures alike, every attempt made by a scheduled deployment produces its own record, kept apart from the session lifecycle and called a deployment run.